**Q: So I've got my Zoom meeting page in an iframe, but my outer page holds the meeting number. How do the two talk to each other?**

Through `postMessage`, with a `type` field on each message. The Web SDK Embedding guide in the partner-built Zoom plugin for Claude (Anthropic's knowledge-work-plugins repository) has the parent call `iframe.contentWindow.postMessage` with an explicit target origin. Its example sends `JOIN_MEETING` with a meeting number and password:

```javascript
const iframe = document.getElementById('zoom-frame');
iframe.contentWindow.postMessage({ 
  type: 'JOIN_MEETING',
  meetingNumber: '123456789',
  password: 'pass'
}, 'https://your-app.com');
```

In the other direction, the meeting page inside the iframe calls `window.parent.postMessage`. That example sends `MEETING_STATUS` and uses `'*'` as the target origin:

```javascript
window.parent.postMessage({
  type: 'MEETING_STATUS',
  status: 'joined'
}, '*');
```